**Getting files and screenshots into a Claude Code prompt**

An error dialog, a UI mockup or a whiteboard photo can go straight into a Claude Code prompt, either by dragging the image into the terminal or by pressing Ctrl+V. Mac users should note that Cmd+V handles text only, so the image shortcut stays Ctrl+V there too. A file needs no pasting at all. To have it read before Claude replies, write its path, with tab completion available, after the `@` character.